**The `is the egress boundary` boot log line**

`network: proxy <host> is the egress boundary` is the boot log line that confirms proxy-only egress is active on a Claude apps gateway (v2.1.277 or later), meaning the gateway hands unresolved hostnames to the forward proxy. It appears at the default log level. If one of the three required conditions fails (`HTTPS_PROXY` or `HTTP_PROXY` set, `NO_PROXY` and `no_proxy` empty, `CLAUDE_GATEWAY_ALLOW_LOOPBACK` not turned on), the log shows a warning naming the variable, and the gateway keeps the default behavior.